The MCP (Model Context Protocol) server primitives each serve their own part of the application stack. Tools serve the model, which calls them to accomplish tasks. Resources serve the app, whose code fetches their data for UI or context. Prompts serve the users, who trigger them as predefined workflows. The party served is in each case also the party in control.